Inheriting a genealogy-research tool, a new maintainer finds a constant that fixes how many tokens Claude may spend reasoning, passed as `budget_tokens`. He wants Claude to scale its reasoning to each family-tree question, and asks where the constant goes in the new request.

It has no place there. Adaptive thinking, which lets Claude determine per request whether to think and for how long, takes no `budget_tokens`. The developer sets no token budget, so a conflicting-records puzzle gets the reasoning that it needs and a simple name lookup stays fast. The setting in Python has only a type:

```python
thinking={"type": "adaptive"}
```

For code that still sets a fixed budget, Anthropic's extended thinking migration guide describes how to move it over. Afterward, the main control over depth is effort, whose levels run from `low` to `max`.